A hotel group is adding a TypeScript service that drafts replies to guest reviews. The service already has an identity from SPIRE, the open-source SPIFFE implementation, and the developer wants the shortest route to presenting it to the Claude API.

With Workload Identity Federation, the Anthropic SDK trades a JWT-SVID, the signed token that carries a workload's SPIFFE ID, for an Anthropic access token. The SDK can obtain that JWT-SVID in two ways. It can read a file that the spiffe-helper sidecar keeps up to date, or it can call a token provider that fetches the JWT-SVID from the SPIFFE Workload API.

The file suits this team, because it takes the least code and works in every SDK language. The token provider needs a SPIFFE Workload API client library, and the Java SDK does not accept one.